**Q: I thought a data pack from the datapack-builder skill was basically the three financial statements and nothing more. Does it need any written analysis?**

It needs more than the statements. The datapack-builder skill in Anthropic's investment-banking plugin (financial-services repository on GitHub) has content completeness items in its final delivery checklist. They do require complete financial statements: IS, BS and CF, meaning income statement, balance sheet and cash flow. They also require comprehensively captured operating metrics, clearly stated assumptions, and documented normalization adjustments, such as adding a truly non-recurring restructuring charge back to EBITDA.

On the written side, the checklist asks for an executive summary that is clear, concise and impactful, for compelling investment highlights, and for market analysis that provides context.